**The /explain-error command in the PayPal plugin for Claude**

`/explain-error` is a slash command included in the PayPal plugin for Claude, a development plugin for integrating payments, subscriptions, invoices and disputes with PayPal's APIs. The command explains a PayPal API error, whether it comes as an error code or as a message, and provides actionable solutions for it.

```
/explain-error
```